**Q: The Pyvar Arch Compute plugin is marked "Verified." Am I right that this means Anthropic checked who the developer is?**

Yes, that reading is correct. In the Claude marketplace, the Pyvar Arch Compute listing has a field called "Developer tier", and its value is Verified. The listing explains the label this way: "Verified plugins come from developers whose identity Anthropic has verified." The statement is about the identity of the developer behind the plugin, and Anthropic is the party that did the verifying. For Pyvar Arch Compute, then, the Verified tier tells you that the plugin comes from a developer whose identity Anthropic has confirmed.